**When Claude Desktop's SSH policy warning stays silent**

The policy warning in a Claude Desktop SSH remote session ("Your organization's policy isn't fully applied on `<host>`") and its OpenTelemetry collector event, `desktop_ssh_policy_check_failed`, can both be missing on a host that doesn't apply the policy. The check behind them exists in Claude Desktop 3.6556.1 or later. Neither signal appears in these cases:

* The host's Claude Code version doesn't report its permission rules.
* The policy has no deny or ask rule, and Claude Code itself doesn't report that it left the policy out.

After Claude Desktop restarts, the warning doesn't return until Claude Code has answered again.